**Never used PKCE. How do I make a "code challenge" in Python?**

*Sign in with Claude wants one and I don't know what it is. Do I make up a string?*

You make up one random string and derive the other from it. PKCE stands for Proof Key for Code Exchange. The random string is the code verifier, and its `S256` hash is the code challenge. Sign in with Claude (beta) requires PKCE with `S256`.

The `authlib` package computes the hash:

```python
import secrets
from authlib.oauth2.rfc7636 import create_s256_code_challenge

code_verifier = secrets.token_urlsafe(64)
code_challenge = create_s256_code_challenge(code_verifier)
```

The challenge goes in the authorization URL as `code_challenge`, next to `code_challenge_method=S256`. Keep the verifier with the user's browser session, and send it when your back end exchanges the code for an ID token. Each sign-in gets a new verifier.